**Auditing model IDs in a codebase that uses Claude structured outputs**

Suppose a repository has several services that return JSON bodies written by Claude. Each relies on structured outputs, the Claude Platform feature to choose when an answer must match a JSON schema sent with the request, as an API response does. Before a cleanup, an engineer searches for every `model=` string and sorts the results by family to confirm that each one supports the feature.

**Opus.** Seven IDs qualify. From the 5-series they are `claude-opus-5`, `claude-opus-5-5` and `claude-opus-5-6`. From the 4-series they are `claude-opus-4-5-20251101`, `claude-opus-4-6`, `claude-opus-4-7` and `claude-opus-4-8`.

**Sonnet.** Four IDs qualify: `claude-sonnet-4-6` from the 4-series, then `claude-sonnet-5`, `claude-sonnet-5-5` and `claude-sonnet-5-6`.

**Haiku.** There is one supported ID per series, `claude-haiku-4-5-20251001` and `claude-haiku-5-5`.

**Fable.** The three supported IDs are `claude-fable-5`, `claude-fable-5-1` and `claude-fable-5-2`.

**Mythos.** The numbered IDs `claude-mythos-5`, `claude-mythos-5-1` and `claude-mythos-5-2` support the feature, and so does `claude-mythos-preview`.

The search turns up three strings. A billing service uses `claude-sonnet-4-6`, a sign-up service uses `claude-haiku-5-5`, and an experiment uses `claude-fable-5-1`. All three match a supported ID exactly, so none needs to change for the sake of structured outputs.

Version numbers do not line up across families, which is why the engineer compares full strings. A 5-6 version is supported for Opus and Sonnet, while the 5-1 and 5-2 versions on the list belong to Fable and Mythos.